**"Claude's iOS Simulator tools are turned off by your organization."**

This message in the iOS Simulator pane (public beta in Claude Code Desktop on macOS) means your organization set one of these:

* A required sandbox in managed settings, on Claude Desktop v5.1231.0 or later
* Claude Desktop's `allowedWorkspaceFolders` policy on the Mac, also on v5.1231.0 or later
* The `disableMobileSimulatorTools` managed setting

Ask your administrator to remove each one that is set. An administrator who requires the sandbox can keep it and set `allowMobileSimulatorToolsOutsideSandbox` instead, accepting that the build scripts and apps Claude runs with these tools execute on the Mac outside the sandbox.